# How to apply an Amazon Bedrock guardrail in the Claude apps gateway

The Claude apps gateway is configured by one YAML file, conventionally `gateway.yaml`, and its `upstreams` list says where inference goes. To have an Amazon Bedrock guardrail apply to every inference request the gateway sends through a Bedrock upstream, follow these steps. The gateway server needs Claude Code v2.1.281 or later.

1. **Add a `guardrail` block to the `provider: bedrock` upstream.**

```yaml
upstreams:
  - provider: bedrock
    region: us-east-1
    auth: {}
    guardrail:
      id: gr-abc123
      version: "1"
```

   `id` accepts the guardrail ID or its full ARN. `version` accepts a published version number or `DRAFT`. Keep the quotes around the number, because a bare `1` fails at boot.

2. **Grant the permission.** The principal that signs this upstream's requests needs `bedrock:ApplyGuardrail` on the guardrail. That principal is the gateway's AWS principal, or, if the upstream uses `assume_role`, the role named in `role_arn`.

3. **Cover the other Bedrock upstreams.** If the file lists several `bedrock` upstreams, set `guardrail` on every one of them or on none. The gateway refuses to start on a mix, since failover could otherwise send a request to a Bedrock upstream that has no guardrail.

4. **Check whether your filters need input tags.** Amazon Bedrock applies some guardrail filters only to input that carries tags, and by default the gateway adds none. With the configuration above, such a filter doesn't run on traffic through the gateway. The `input_tagging` key in the `guardrail` block adds the tags and needs Claude Code v2.1.316 or later on the gateway server.

The gateway reads its file once, at startup, with `claude gateway --config /path/to/gateway.yaml`, so the guardrail takes effect at the next start.